**Why would a fresh upgrade of self-hosted Claude Managed Agents refuse to boot over an API key? Ours has worked for months. It's `<pick-a-strong-server-api-key>`, and we're coming from 0.16.0.**

That string is the sample server API key, not a secret. It is publicly known, so when you upgrade from 0.17.0 or earlier, the new release doesn't start while `CMA_SERVER__API_KEY` still has that value.

Fix it on the release you are running today, before the upgrade, and choose a time when no session is running. Plan the handover to your clients as well: once your servers restart with the replacement key, any client that keeps sending the sample key gets a `401` error. Give each client the new key before you start it again.